Late in the evening, a freelance translator uploads the instructions he wrote for Claude and gets rejected with a complaint about the block at the top of his file.

The error reads "Invalid frontmatter." Anthropic's "The Complete Guide to Building Skills for Claude" attributes it to a YAML formatting issue. Frontmatter is the YAML block in a skill's SKILL.md file that holds fields such as `name` and `description`. The guide shows two common mistakes, missing delimiters and unclosed quotes, alongside the correct form:

```
# Wrong - missing delimiters
name: my-skill
description: Does things

# Wrong - unclosed quotes
name: my-skill
description: "Does things

# Correct
---
name: my-skill
description: Does things
---
```

The translator should confirm that a `---` line sits above and below his fields and that every opening quotation mark has a closing one.